**Calls that belong to no customer**

Every night, a game-localization vendor runs a batch of Claude prompts to categorize its own bug reports. The shared HTTP client demands a customer ID for each call, so a developer considers borrowing the ID of a friendly studio or inventing a placeholder customer.

Neither workaround fits. A platform that offers Enterprise Frontier Safeguards (EFS) on Claude Platform sends requests for its own use through its internal organization, with no user profile ID at all. The user profile ID, passed in the `anthropic-user-profile-id` header, identifies a customer, and the nightly job serves the vendor itself.

The fix is a separate path in the client. Customer requests keep the header and go through the workspace that matches the customer. The bug-report job leaves the header off and goes through the vendor's internal organization.